To let an agent's sandbox call one outside API while general internet access stays closed, a developer using Claude Managed Agents (beta) names that API's host in a cloud environment with `limited` networking. Only the hostname is written: `api.example.com` is the right form, with the scheme, port number and path all left off. A wildcard pattern like `*.example.com` is the other accepted form. These entries go in the `allowed_hosts` array inside `networking`, spelled `allowedHosts` in the Java and PHP SDKs and `AllowedHosts` in C# and Go.